**Q: Can a Claude Managed Agents session be idle while one of its workflow runs is still open? I thought an open run always held the session in `running`.**

It can. A workflow run, the background execution of a program that the agent wrote to run many agents, keeps the session `running` while the run itself is running. A paused run doesn't, so in the Managed Agents beta the session can go idle even though the run hasn't ended.

Budgets are one example: when the session hits its budget, it goes idle with the stop reason `budget_reached`. Don't read that idle as completion. The work isn't done until the run ends, which you see as `workflow_run.status_ended` on the session's event stream.